**Who submits the charter and who approves the first members**

Deciding who appears on the first member list of a new Model Context Protocol (MCP) working group is a matter for approval by one role, the WG Lead (WG stands for working group). Submitting the charter is the job of the people who proposed the group. The order is fixed for the charter: proposers obtain sponsorship first and submit the charter afterward.